**Q: Claude Fable 5.2 supports fast mode, so my Claude Managed Agents agent can keep `speed: "fast"` after the upgrade, yes?**

No, take it out. When you move an agent in Claude Managed Agents to Claude Fable 5.2 or Claude Mythos 5.2, remove `speed: "fast"` from the agent's `model` object. The fast mode support those two models have on the Claude API is for Messages API requests.

There's a second case that calls for the same edit. Look up the model you're moving to in the "Availability of fast mode" list, and if it doesn't appear there, drop `speed: "fast"` from your requests as well.